**Briefing for plugin and skill authors: Claude Code 2.1.269**

Claude Code is Anthropic's agentic coding tool, which runs in the terminal and in IDEs. Its 2.1.269 release contained four items of interest to people who build plugins, skills and hooks.

**Scored evaluation of a plugin.** The release introduced `claude plugin eval`. The command takes a plugin's eval suite, runs it against Claude Code, and returns results that are scored and reproducible. Output comes in two forms, JSON and an HTML report. The command's options are listed by its help flag:

```bash
claude plugin eval --help
```

**A clearer error for short names.** A skill that ships inside a plugin has a full name as well as a bare name. When the Skill tool reports "Unknown skill" and the bare name matches exactly one plugin skill, the error now gives that skill's full name. The condition matters, because the improvement covers the case of a single match.

**A prefix for synced skills.** In cloud sessions, skills synced from claude.ai are now named `anthropic-skills:<name>`, which is how Claude Desktop names them. The bare name still works, provided that nothing else uses it. If another skill takes the same bare name, the prefixed form is the one that identifies the synced skill.

**Hook editing in VS Code.** The VS Code extension gained a Hooks dialog, reached from the command menu. It displays hooks and lets a user add, edit or remove them in user, project and local settings. Hooks that come from a plugin can be viewed there but not changed: plugin hooks stay read-only, as do managed hooks and session hooks.